`terminalTitleFromRename` is a Boolean Claude Code setting that decides what the terminal tab shows after you name a session. Claude Code initially titles the tab with text it generates from the conversation. At the default of `true`, a name given with `/rename` or `--name` takes over the tab. At `false`, the generated title stays. The session name remains in effect either way, so `/resume <name>` and the session picker still locate the session. Any settings file can carry the key.

```json
{
  "terminalTitleFromRename": false
}
```